# Background work with Claude Code cloud sessions

A cloud session is a Claude Code session that runs on cloud infrastructure instead of on your machine, using code from your GitHub repositories. Because it continues without your supervision, it suits work that can proceed while you do something else. Three patterns are common.

**Parallel backlog fixes.** A bug backlog is a list of known issues waiting for attention. You can assign Claude several of those issues and let the tasks run in parallel. Every task advances independently of the others, which means multiple fixes get made at once and none of them needs individual monitoring.

**Queued changes.** Sometimes you have a list of changes to make but don't want to work on them now. Starting them in the cloud and reviewing the results later lets you batch similar work, or delegate during hours when you are focused on a different problem. Documentation is one kind of work to put in such a queue, since cloud sessions can generate or update README files, API documentation, code comments, and user guides.

**Longer test-driven tasks.** In test-driven development, Claude first writes tests that define the expected behavior and then writes code to pass them. Such a task runs longer than a simple code change, but you can leave it to complete in the background. The pull request you review holds both parts, the tests and the implementation.

Consider a developer who will spend the afternoon on a design problem. Before starting, she assigns three backlog bugs, a user guide update, and one test-driven backend change to cloud sessions. She doesn't check on them individually, and she reviews the results at the end of the day.